To see which requests an AI security server has turned down, a Claude Enterprise organization looks in the Activity Feed. That server is the HTTPS service Anthropic calls for a verdict under Inference hooks, and no denial goes unrecorded: each produces a compliance activity. While the circuit breaker is tripped after sustained webhook failures, Anthropic stops contacting the server and records no per-request Inference hooks activities. The activity type to look for when reviewing denials is `inference_hooks_request_denied`.